For search engine optimization (SEO) on GitHub, the Claude marketplace lists a plugin that takes the form of an Agent Skill. The maker credited on its page is Devkind, and the page marks the plugin as Anthropic verified. Anyone looking for it among the marketplace's plugins will find it under the title GitHub SEO Skill by Devkind.